The same Windows laptop serves a graduate student for coursework, email and everyday browsing. He asks whether an agent running his experiments in a sandbox could open his browser data, mailbox or saved passwords.

With Anthropic Sandbox Runtime (srt), whose Windows support is alpha, sandboxed commands read parts of the user profile through the profile read grant. Browser, mail and password-manager data are among its protected paths, which are never granted and are explicitly denied to the sandbox group.

The list covers the `User Data` directories of Chrome, Edge and Brave in every channel, and of Chromium, Vivaldi and Yandex Browser; Opera's directories; and the profile directories of Firefox, SeaMonkey and Thunderbird. It also covers `EBWebView` directories under `%LOCALAPPDATA%\<app>` and `%LOCALAPPDATA%\Microsoft\<app>`, and the password managers 1Password, Bitwarden, KeePass and KeePassXC.